**A PDF described in JSON by the Claude API**

Consider a 102400-byte PDF created on 2025-04-15, with an expiry timestamp of 2025-05-15 and an ID of `file_011CNha8iCJcU1wXNR6q4V8w`. The JSON below is how the Claude API describes such a file.

```json
{
  "id": "file_011CNha8iCJcU1wXNR6q4V8w",
  "created_at": "2025-04-15T18:37:24.100435Z",
  "filename": "document.pdf",
  "mime_type": "application/pdf",
  "size_bytes": 102400,
  "type": "file",
  "downloadable": false,
  "expires_at": "2025-05-15T18:37:24.100435Z"
}
```

This body is the example 200 response for `GET /v1/files/{file_id}`, the endpoint called Get File Metadata.